**A conversation about turn count in a Claude Opus 4.8 coding product**

*Mara:* The same feature request used more tokens in our IDE chat than in our background agent. Both run Claude Opus 4.8. Is something broken?

*Devin:* Probably not. The background agent is autonomous and asynchronous, with a single user turn. The IDE chat is interactive and synchronous, with many. Claude Opus 4.8 tends to spend more tokens in the interactive setting, chiefly because it reasons more after user turns.

*Mara:* So those tokens are waste.

*Devin:* They can buy something. In a long interactive session, that reasoning can improve instruction following, coding capability and long-horizon coherence, meaning that the work holds together over many steps. The price is higher token usage.

*Mara:* How do we get good results and stay efficient?

*Devin:* Three moves. Set the effort parameter, which trades capability against speed and cost, to `xhigh` or `high`. Add autonomous features, an auto mode for instance. And cut the number of times that the user has to step in.

*Mara:* With fewer check-ins, how does the model learn what the user wants?

*Devin:* From the first human turn. It should carry the task, the intent and the relevant constraints. Claude Opus 4.8 is more autonomous than prior models, so a clear, accurate and well-specified description at the start helps to maximize its performance.

*Mara:* Our users like to type one vague line and refine as they go.

*Devin:* That habit works against them. An ambiguous or underspecified request, fed in piece by piece over several turns, tends to reduce token efficiency, and sometimes performance too.